The delay before any content starts streaming has its own measurement in the TypeScript Agent SDK, from v0.3.260 onward. The clock stops at the first `content_block_start` or `content_block_delta` stream event. Because thinking blocks are treated as content, an event for a thinking block can be the one that stops it. The value is in milliseconds, is missing from error results, and sits on the success arm of `SDKResultMessage` as `first_content_frame_ms`.